**`AskUserQuestion` and its input type**

`AskUserQuestion` is a built-in Claude Code tool in the TypeScript Agent SDK that asks the user clarifying questions during execution. Its input type, `AskUserQuestionInput`, requires a `questions` array, while `answers`, `annotations` and `metadata` are optional. Every question needs `question`, `header`, `options` and `multiSelect`; within an option, only `preview` may be left out.

```typescript
type AskUserQuestionInput = {
  questions: Array<{
    question: string;
    header: string;
    options: Array<{ label: string; description: string; preview?: string }>;
    multiSelect: boolean;
  }>;
  answers?: Record<string, string>;
  annotations?: Record<string, { preview?: string; notes?: string }>;
  metadata?: { source?: string };
};
```